Turning off Claude's built-in browser for a Team or Enterprise organization means that neither users nor Claude can open it. The Claude in Chrome extension isn't affected by the change. Claude Code is affected: on the latest Claude desktop app, the browser in Claude Code then opens only local development servers. The **Built-in browser** setting is in **Organization settings > Capabilities**.